For work on compounds, targets and trials, Anthropic's bio-research plugin lists four MCP servers: a database of bioactive compounds, a platform for discovering drug targets, the ClinicalTrials.gov registry of clinical trials, and a clinical data platform that offers clinical trial site ranking and platform help. The plugin's `start` skill has Claude report on these together, in the group called "Drug Discovery & Clinical".